**Retry table for `429` and `503` (project tags, beta)**

`429` and `503` errors from the Claude Admin API for project tags can both be retried.

| Status | How to retry |
| --- | --- |
| `429` | Wait the number of seconds in the `retry-after` header, then send the request again. |
| `503` | Send the request again. |

After a `503` on a `POST` request, the change might already be in place. Repeating the request leaves the same result.